**The Transactional Email & Deliverability - Automations.app plugin: messages and their triggers**

Transactional Email & Deliverability - Automations.app is a plugin listed in the Claude marketplace on claude.com. It provides 8 skills for building transactional emails, and it names three kinds of website as its audience: ecommerce, SaaS (software as a service), and service websites. A transactional email is a message tied to a particular action or event involving one recipient, such as a purchase or a login attempt.

The plugin's marketplace listing names the messages that it drafts. They can be sorted by the moment at which a recipient meets them. Receipts, order updates, and shipping updates follow a purchase. Password resets, magic links (links that sign a person in), and verification codes concern access to an account. Booking reminders concern a reservation or appointment.

A drafted message also needs a trigger, and the listing covers that side of the work as well. It says the plugin maps webhooks and product events to email templates. A webhook is an automated notification that one system sends to another when something happens, and a template is the reusable form of a message. Mapping connects the two, so that a given event corresponds to a given email. Alongside the mapping, the listing says the plugin prevents duplicate sends, meaning the same email going out more than once.

These capabilities are claims made in the plugin's own marketplace listing. They cover both the content of a message, such as a receipt or a verification code, and the link between an event and the template that answers it.